**Finding out why an SSH remote session failed in Claude Desktop**

An administrator who needs the cause of a failed SSH remote session starts from what the user sees in the app. Ask for the title of the error card, or have the user copy the text that appears under **View details** on that card, and look up either one. Allow for differences in wording if the device runs an older Claude Desktop release, because messages can be worded differently there.